Working across a whole portfolio of client companies is possible for accounting-firm users who query their books through Claude. Every client company in such a user's portfolio falls within reach, on a read-only basis and subject to the permissions the user already has. This capability belongs to the Pennylane connector, which ties Claude to Pennylane, an accounting and financial management platform for SMEs and their accounting firms.